To free disk space, a student working on her thesis project cleared out several folders. Among them were the files of a security scan that had halted midway. Back in the session that ran it, she wonders whether the scan can still be finished.

The answer depends on one file. When she types `/claude-security continue the scan`, the Claude Security plugin for Claude Code follows its `continue-scan.md` recipe. Claude first finds the `args` and Run ID of the scan's last `Workflow` call. The recipe then has it read `scan-meta.json` in that call's `runDir`, the scan's run directory, where a `revision.commit` entry may record the commit that was scanned.

If `scan-meta.json` is gone, Claude is told to say that nothing is left to continue, and to stop there.